# Who supplies each worker environment variable

In Claude Managed Agents (beta on the Claude API and Claude Platform on AWS), a worker claims work items from the queue of a `self_hosted` environment. The `ant` CLI worker deals with seven environment variables, which are easiest to learn by asking who sets each one.

**The operator, on the worker host.** `ANTHROPIC_ENVIRONMENT_ID` identifies the environment whose queue is served, and `ANTHROPIC_ENVIRONMENT_KEY` authenticates the worker to that queue. The flags `--environment-id` and `--environment-key` carry the same two values and read from these variables. A third variable, `ANTHROPIC_BASE_URL`, is optional and replaces the default API endpoint.

**The poller, for an `--on-work` script.** The poller is `ant beta:worker poll`. Given `--on-work`, it stops running tools in process and calls the named script for every work item it claims. The poller sets `ANTHROPIC_SESSION_ID` to the session that the item represents and `ANTHROPIC_WORK_ID` to the item itself. It also hands down the environment ID and key that the operator set. The work item arrives as JSON on the script's standard input.

**The operator, by forwarding.** `ANTHROPIC_WORK_SECRET` holds the work item's secret for its session. Although the value belongs to a single work item, the poller does not set it. The operator has to forward the secret and set the variable.

**The operator, on a webhook handler host.** `ANTHROPIC_WEBHOOK_SIGNING_KEY` verifies incoming webhook payloads, so it belongs on the host that handles them.

| Set by | Variables |
| --- | --- |
| You, worker host | `ANTHROPIC_ENVIRONMENT_ID`, `ANTHROPIC_ENVIRONMENT_KEY`, `ANTHROPIC_BASE_URL` |
| Poller | `ANTHROPIC_SESSION_ID`, `ANTHROPIC_WORK_ID` |
| You, forwarded from the work item | `ANTHROPIC_WORK_SECRET` |
| You, webhook handler host | `ANTHROPIC_WEBHOOK_SIGNING_KEY` |